**Q: I assumed stdio was the safe transport for MCP, since it's only stdin and stdout. Doesn't the SDK shield my client from a misbehaving server?**

It doesn't, and that is by design. Most local Model Context Protocol (MCP) servers use the stdio transport: the client spawns the server as a subprocess, and the two communicate over stdin and stdout. The client and that server share one trust domain, running side by side with the same privileges.

Neither the protocol nor the MCP SDKs defend one peer against the other, and the SDKs assume full trust between stdio peers. A server already has code execution on your machine once it is launched, so the transport has no boundary left to enforce. The stdio transport is not a sandbox.